Two clocks run while you connect an AWS account to Anthropic for zero data retention (ZDR) on Amazon Bedrock, which is why the request should start only when your terms-accepting admin is available. One hour is the life of the link that you assemble from the AWS CLI's application token and send to that admin. The shorter limit, 10 minutes, covers linking the account in the same browser after the portal opens, and overrunning it calls for a new access request in AWS. The portal in question is Anthropic's Verification Portal.